# Which pagination style does a Claude Enterprise Admin API list use?

The user management lists in the Admin API page in two ways, and the resource decides which one applies.

**Members and invites are paged by ID.** Send `limit`, which defaults to 20 and goes up to 1,000, along with no more than one of `before_id` and `after_id`. Each response supplies `first_id` and `last_id` to page from. You are finished when `has_more` is `false`.

**Groups and custom roles are paged by cursor.** The response includes an opaque `next_page` value. Pass it back unchanged in the `page` parameter, and stop once `next_page` comes back `null`.

The meaning of the limit also depends on the client:

| Client | Member and invite lists | Group and role lists |
| --- | --- | --- |
| SDK iteration (`limit`) | Page size | Page size |
| `ant` CLI (`--limit`) | Total number of results | Page size |

An SDK loop fetches later pages automatically, so a small `limit` does not cap the output. In the CLI, `--limit` does cap the number of members or invites returned.

Page size matters because of rate limits. Admin API endpoints share an allowance of 100 requests per minute for each organization, and requests beyond it receive 429 Too Many Requests. Listing 2,000 members takes 100 requests at the default page size of 20, which is a full minute's allowance, but only two requests at `limit` 1,000. Invite creation is counted under its own limit of 1,200 requests per hour instead.